`permission_policy` is the field that holds a custom tool's permission policy in Claude Managed Agents (beta). When an agent or a session is updated, the field has to be included for each custom tool sent, or that tool's policy goes back to `always_allow`. Code that reads tools from the API and sends them back should check that the outgoing request still contains the field.